**What state is a Slack channel in after a refused setup request?**

A Set Up Slack Channel request in the Claude Tag API does two things in order: it sets the channel up, and then it applies the settings. The API is in beta for Claude Enterprise organizations and needs the header `anthropic-beta: experimental-claude-tag-2026-10-21`. What is left after a refusal depends on whether the channel was set up beforehand.

**The channel was new.** A channel setup error means that the first step worked and the second didn't. The response gives the new channel's ID in `error.details.slack_channel_id`, in a form like `slch_011CZkZmRt4vNq8sHbYw2KdX`.

| `error_code` | Status | State afterward | Returned ID |
| --- | --- | --- | --- |
| `slack_channel_set_up_settings_refused` | `400` | Set up, nothing stored | Names the channel |
| `slack_channel_set_up_environment_not_found` | `404` | Set up, nothing stored | Names the channel |
| `slack_channel_set_up_settings_conflict` | `409` | No setting stored, apart from the reply mode exception | Not reliable |

In the first row, the message has the form `settings.{setting}: {reason}`, where braces mark the parts that vary. In the second, it is `settings.environment_id: names no environment the organization can use`. Both call for a corrected setting, which can go in either a change to the channel's settings or a repeated setup request.

The last row differs because another change overlapped the request, and that change might have removed the channel or replaced it.

**The channel was already set up.** The request then behaves as an update, and its failures are an update's errors. Whatever the channel had stored survives the refusal. The one caveat is the reply mode exception, which applies after a `409`.